Suppose a reporting tool was built for a Claude Console organization and now has to serve a Claude Enterprise organization too. The endpoints it calls, the parameters it sends and the response fields it reads stay as they are, but the credential differs by organization type. In the Enterprise organization, the tool can also split cost and token usage by claude.ai project and project tag to charge costs back. This is how Claude Platform's beta Usage and Cost Analytics API works.